**I set `prefix_mismatch_behavior` to `"drop_block"` and the errors vanished. Free fix, right?**

Not necessarily: it can cost you output tokens. The beta setting `thinking.block_binding.prefix_mismatch_behavior` (header `thinking-binding-controls-2026-08-01`) makes the Messages API drop thinking blocks that were invalidated by edits to the system prompt, tools, or earlier messages. When Anthropic tested Claude Fable 5.2 with earlier thinking dropped on every turn, the model did its thinking again and produced more output tokens.

Every-turn dropping is the worst case. How much your usage grows depends on how frequently your harness edits earlier turns. Measure output tokens on your own tasks before you rely on `"drop_block"`. An append-only history, apart from compaction and context editing, drops no thinking at all.